An amateur hockey league offers each team a practice-planning assistant. The developer fears that 24 teams mean 24 copies of the agent's setup, and also wants a team's accumulated notes put away when that team disbands, without touching the rest.

With Claude Managed Agents, the difference between teams can live in memory stores instead of in the agent. A memory store is a beta feature: a set of text documents that persists across sessions. Create one store for each team, keep a single agent configuration, and pass the right team's `memory_store_id` in `resources` whenever a session is created. The same mapping works per end user or per project.

Separate stores also get separate lifecycles. A team's store outlives any single planning session, and it can be archived on its own schedule when the team folds.